An incident responder in a Claude Enterprise organization may need more room to spend while an incident is open, without keeping that room afterward. Automation can provide it by saving the cap that applies today, writing a higher one as the incident begins, and reversing the change after closure. Let the incident management system decide whether the increase happens, for example by demanding the ID of a live incident that lists this person as assigned. The reads and writes of the cap go through the Spend Limits API.